**I've got `"fastMode": true` in my Claude Code settings, so every new session should start fast, right? I just moved to Fable 5.2 and that isn't happening.**

Fable 5.2 has an extra condition. For that model, the saved value isn't enough to start new Claude Code sessions in fast mode, the option that gives more speed at a higher cost per token. You also need to have run `/fast` while Fable 5.2 was the model in use. If your saved `true` came from turning fast mode on under a different model, that explains what you're seeing. Start a session on Fable 5.2 and turn fast mode on there with `/fast`, and the saved setting can then apply to new Fable 5.2 sessions.